A bakery owner is hiring a second pastry cook and still has the job ad she wrote two years ago. She wants help with a new ad but wonders whether Claude will start over and ignore the old one.

The job-post-builder skill in Anthropic's Small Business plugin, published in the GitHub repository anthropics/knowledge-work-plugins, tells Claude to build on what she has. The skill works in phases, and one rule governs three of them: Phase 3 (job post), Phase 4 (interview guide) and Phase 5 (offer letter). If Phase 2 turned up an existing job post, interview guide or offer letter, that document becomes the structural template. Her old ad therefore sets the structure of the new job post, and an interview guide or offer letter of hers that Phase 2 turned up would do the same in its own phase.